**Worked example: one chat across two UTC days in List User Activity**

This example traces a chat in Chat and Cowork unified through the List User Activity endpoint of the Claude Enterprise Analytics API. It assumes that the session rule announced on November 20, 2026 has already reached the chat. `chat` and `sessions` are the two objects in `chat_cowork_unified_metrics`.

*Monday (UTC).* A user asks three questions about a sales report, and Claude uses a connector while answering. No session exists yet, so these messages add to `message_count` in `chat`. Claude then successfully creates a file. File creation is one of three triggers, along with successfully running a Bash command or editing a file, so a session starts. Later messages that day add to `message_count` in `sessions`. In most chats, connector use splits at that same point for `connectors_used_count` and `distinct_connectors_used_count`. Tool actions and file edits during the session count in `sessions`, under `action_count` and `file_edit_count`. The session closes when Monday ends in UTC.

*Tuesday (UTC).* The user returns with questions, and Claude uses a skill but runs no Bash command and creates or edits no file. Tuesday has no session, so the messages count in `chat`. The skill use still counts in `sessions`, because skill and plugin use lands there even on a day without a session.

*Conversation counts.* The chat counts in `chat.distinct_conversation_count` on both days. Any message that day is enough, even one attributed to `sessions`.

*Comparison with the previous rule.* A chat that had moved into a Cowork cloud session (a sandbox where Claude runs code) on Monday would also have counted as a session on later days. Across many chats, `sessions.distinct_session_count` can now be higher, or lower for some users. `action_count` and `file_edit_count` can go either way, and artifact counts can move between `chat` and `sessions`.